# Before and after: replacing a setup script with the `packages` field

An agent in the Claude Managed Agents beta used to spend its first turns installing tools from a handwritten list: Graphviz, the `hyperfine` benchmarking tool at 1.18.0, Express at 4.18.0 and SQLAlchemy at 2.0.30. A cloud environment, which defines the sandbox that sessions run in, can do that work before the agent touches the sandbox.

The same list, rewritten for the Python SDK:

```python
environment = client.beta.environments.create(
    name="benchmark-tools",
    config={
        "type": "cloud",
        "packages": {
            "pip": ["sqlalchemy==2.0.30"],
            "npm": ["express@4.18.0"],
            "cargo": ["hyperfine@1.18.0"],
            "apt": ["graphviz"],
        },
        "networking": {"type": "limited", "allow_package_managers": True},
    },
)
```

Four things change in the move.

**Structure.** Each key names a package manager and holds a list. Six keys exist: `apt` for system packages through apt-get, `cargo` for Rust, `gem` for Ruby, `go` for Go modules, `npm` for Node.js and `pip` for Python.

**Order.** The managers run alphabetically. Although `pip` comes first above, `apt` runs first and `pip` last.

**Pins.** The version separator varies: `==` for `pip`, `@` for `npm` and `cargo`, and a colon for `gem`, as in `"rails:7.1.0"`. A `go` entry takes the form `"golang.org/x/tools/cmd/goimports@latest"`. Pinning is optional.

**Network permission.** Because the mode is `limited`, `allow_package_managers` has to be `True`; remove it and the API answers with a 400 error. The flag lets the sandbox reach the package registries and code hosts. If the benchmark must call some other service, that service's host goes into `allowed_hosts`.